Reduced verbosity is one trait of Claude's latest models: they might skip detailed summaries for efficiency unless prompted otherwise. During tool use, this can mean jumping from a tool call directly to the next action with no verbal recap. For more visibility into the work, add this line to the prompt:

```text
After completing a task that involves tool use, provide a quick summary of the work you've done.
```

Some models depart from the default. Claude Opus 5, for instance, can write long user-facing responses.